**The dispatcher log flags a session as apparently deleted with a leftover volume. Safe to `kubectl delete` right away?**

Verify first. With the port of your self-hosted Claude Managed Agents server forwarded and `ANTHROPIC_API_KEY` set, ask for the session using the `ant` CLI:

```bash
ant --base-url http://127.0.0.1:8400 beta:sessions retrieve --session-id <session-id>
```

Continue only on `404 Not Found` with `Session not found`. If a session prints, it isn't deleted, and you should stop.

Once confirmed, remove the Kubernetes object that owns the volume:

```bash
kubectl -n cma delete sandboxes -l anthropic.com/session-id=<session-id>
```

That form is for GKE, and other clusters use `sandboxclaims` instead of `sandboxes`. The session's `/workspace` files are removed with it unless the storage class's reclaim policy is `Retain`.